**I'm new to running an advisory practice and came across Invesco for Advisors in the Claude marketplace. What is it supposed to do for someone like me?**

According to Invesco's listing, the Invesco for Advisors plugin for Claude connects advisors with Invesco for two things: solutions and practice support. Invesco names three ways in which these can help. They can help you simplify complexity, strengthen client outcomes and grow what matters for your business. In the listing's words: "Connect with Invesco for solutions and practice support that can help you simplify complexity, strengthen client outcomes and grow what matters for your business." Note that Invesco writes "can help", so this is the company's statement of what its support can do, not a promise of a result.